Florists get many changes of heart. At one flower delivery startup, the Claude chat assistant ends each "please stop tomorrow's bouquet" conversation by filing a ticket that a staff member works through hours later. The developer wants the matter settled inside the chat.

Tool use lets a Claude customer service agent look up customer information, retrieve order details and cancel orders on behalf of the customer. Claude, here `claude-opus-5-6`, names a tool and its arguments, and the application runs the matching function. In Python, the startup's own functions are dispatched like this:

```python
def handle_tool_use(func_name, func_params):
    if func_name == "get_customer_info":
        return get_customer_info(**func_params)
    if func_name == "get_order_details":
        return get_order_details(**func_params)
    if func_name == "cancel_order":
        return cancel_order(**func_params)
    raise Exception("An unexpected tool was used")
```

The return value goes back to the Claude API in a `tool_result` block. This integrates live data into the responses and gives a more personalized and efficient customer experience. A recipe is at https://platform.claude.com/cookbook/tool-use-customer-service-agent.